**Q: Three self-hosted Claude Managed Agents deployments, one model gateway. How can the gateway tell which deployment sent a call?**

Give each deployment its own value for a header, such as `x-tenant-id`, under `inference.headers`. With a distinct value for each of the three, the deployments can be told apart at the model gateway, which is the service that sends their model calls on to a provider.

A secret manager needs similar attention. If your deployments use one, keep each deployment's secrets apart there, following the secret manager limits. Separate databases, server API keys, and workers divide the deployments themselves, and the services they use have to keep them apart as well.